The group-by values `claude_project_id` and `tags.claude_project[cost_code]` (with your own tag key in place of `cost_code`) are in beta in the Usage and Cost Analytics API, under the beta header `analytics-usage-cost-2026-08-24`. They break down usage and cost by claude.ai project and by project tag, a label that an organization puts on a project. Only Claude Enterprise organizations with access to project tags can use either grouping.